**From "Show my open tasks" to a working app in Claude**

Typing "Show my open tasks" can bring a task tracker's app into a Claude conversation, provided its connector is switched on. That toggle sits behind the **+** button in the message box, under **Connectors** or **Plugins**; in Claude for iOS and Android, **+** opens a menu where **Connectors** lists them. Claude may request permission for the tool first. **Always allow** removes the question for that tool in future, while **Allow once** approves just this use. A connector that answers with an app in this way is an interactive connector.